A newsletter platform puts failed API calls in a queue and replays them whenever a worker gets to them. An unlink that failed with `503` is replayed two days later and returns `200` with an empty list, so the job is marked done.

For Linked billing in Claude Platform OAuth (beta), that result can mislead. Repeating `POST /v1/user_profiles/{id}/unlink` with backoff works within a day of the first request, though it also ends any connection that the customer has made since. Beyond a day, a repeat can return `200` with an empty `revoked_connection_ids` and doesn't revoke what remains of the connections the failed request ended. Those can keep OAuth tokens or billing access. The queue should send a revocation request to `auth.claude.com` for each `connection_id` stored before the failure, which works at any time.